**Q: Bedrock guardrail with the prompt attacks filter, traffic going through the Claude apps gateway. How do I get prompts tagged for it?**

A: Set `guardrail.input_tagging` on the gateway's Bedrock upstream. Claude Code 2.1.316 added this option for Claude apps gateway Bedrock upstreams. It wraps prompts in the input tags that an Amazon Bedrock guardrail's prompt attacks filter needs. If you want the system prompt tagged too, use the value `all_messages_and_system`, which also tags the system prompt.